Short prompts have the best chance of being cached on the newest Claude models, where the minimum cacheable prefix is only 512 tokens. A 700-token system prompt marked with `cache_control` clears that bar on Claude Haiku 5.5, on Claude Sonnet 5.5 and 5.6, on Claude Opus 5, 5.5 and 5.6, on Claude Fable 5, 5.1 and 5.2, and on Claude Mythos 5, 5.1 and 5.2. Confirm the figures in Anthropic's prompt caching docs before building on them.